`GET /bundles/{bundle_id}/credentials/{id}` reads one credential of a Claude Tag bundle and leaves the secret out of the response. It is the first step of a secret rotation: read the credential, check its hosts and settings, and only then send the new secret. The check matters because someone might have changed those values. The path follows `https://api.anthropic.com/v1/organizations/claude_tag`, the base of the Claude Tag API, which is in beta and open to organizations on a Claude Enterprise plan.